`organization_installation_preference_inherited` tells whether an organization-owned plugin in the Claude Enterprise Plugins API takes its organization-wide installation value from its marketplace. Deleting the plugin's `organization` setting with `DELETE /v1/organizations/plugins/{plugin_id}/installation_settings/organization` makes the field `true`. From then on the plugin uses the marketplace's default installation setting and follows that default when it changes later. The deletion does not touch settings that individual groups hold for the plugin.